**`is_virtual` in Claude Tag events**

`is_virtual` is a name that can appear beside the changed settings in `updated_fields` of `ccr_agent_updated`, the Activity Feed event for a Claude Tag setting change on a Slack channel or workspace. It names no setting. It means nobody had stored a setting or attached a Bundle there before your request to the Claude Tag API (beta, Claude Enterprise only). Expect it for a channel that had no settings when it was set up, for example by Claude's first use, a person adding Claude, or the API. It also appears for a workspace where Claude was never used, unless connecting its Enterprise Grid set it up.